After creating a tunnel through a pop-up dialog, the developer of an internal parts-catalog assistant for a boatyard tries to reuse the trust entry it produced as a stand-in for a workspace API key. The permission level is not the usual one and could not be picked during setup.

That entry is a federation rule, part of Workload Identity Federation, and its OAuth `scope` defines what the minted token is authorized for. Some products lock the scope when a rule is created from their flow. The MCP tunnels create-tunnel modal is one example: the rules it creates are scoped to `workspace:manage_tunnels`.

For access equal to a workspace API key, the developer creates a separate rule with the default scope, `workspace:developer`. One federation issuer can hold many rules, so both can trust the same identity provider.